**Building a capture tool for preserved-thinking testing. Besides the body, what goes in each record?**

One header only: `anthropic-beta`. Never record `x-api-key` or `Authorization`. The captures feed `drop_block_probe.py`, which replays requests to test preserved thinking, the Claude API check that ties `thinking` blocks to their conversation on models such as Claude Fable 5.1. From a capture it reads the request body and `anthropic-beta` and nothing else, and it warns you when a capture carries a credential. For authentication it uses `ANTHROPIC_API_KEY` or `ANTHROPIC_AUTH_TOKEN` instead. The probe is first-party only: it cannot replay captures taken on Amazon Bedrock or Google Cloud Vertex AI.